A "show the math" follow-up lets a Claude.ai user move from something noticed on an interactive canvas to the formula behind it. Claude answers by building a second visual below, showing the formula in action. On a regression scatter with an influence halo, which marks the point the fit depends on most, the request could be: "The influence halo grew when I moved the point sideways but barely changed when I moved it up. Show me the leverage formula and where horizontal distance shows up in it."